**The Webhooks page's Organization tab: scope and access**

The **Organization** tab on the Claude Console's Webhooks page (platform.claude.com/settings/webhooks) is an alternative to the Admin API for organization webhooks (Claude API, beta). It manages endpoints for two groups: encryption key events and customer-owned storage events. Using it requires the `admin` organization role. The page displays an endpoint's signing secret once, at the moment you create the endpoint or replace the secret.